A request to List Code Artifacts in the Claude Compliance API returns at most 20 Artifacts per page when no page size is given. A client can ask for as few as 1 or raise the cap as high as 100. The query parameter that controls this on `GET /v1/compliance/apps/code/artifacts` is `limit`, so `limit=50` caps a page at 50 Artifacts.